**Q: We set up the Sentry triage example from claude-cookbooks a while back. Now that it's in claude-quickstarts, I assume the scheduled triage itself works differently?**

No. The scheduled triage in the Sentry × Claude Managed Agents example runs the same way in anthropics/claude-quickstarts as it did in the old anthropics/claude-cookbooks version. Two things changed in the move, and both concern configuration.

First, the vault, environment and agent are now defined in `agents/sentry-triage/*.yaml` and created with `./agents/setup.sh` and the `ant` CLI. The old `setup_agent.py`, `update_agent.py` and `agent_config.py` scripts are gone.

Second, the model is set differently. The `COOKBOOK_MODEL` override no longer exists, and you set `model` in `agents/sentry-triage/agent.yaml` instead.